**Our `state` values are 32 random bytes. Nobody can guess one, so isn't finding a matching record proof enough?** *This is for Sign in with Claude.*

Guessing isn't the risk; forwarding is. If your back end takes `state` from the callback URL and uses it to look up the stored sign-in values, any browser that opens a forwarded link produces a match, and your user can end up signed in as someone else. Read the expected `state` from the session of the browser that delivered the callback, then compare the callback's value with it. On a mismatch or a missing `state`, stop and redirect to an error page. Sign in with Claude is a Beta Service, and its behavior can change during the beta.